### Should I call the events endpoint with `httpx` myself?

Preferably not. Building your own HTTP layer with `httpx` or `requests` to receive events from a Claude Managed Agents session leaves deadline handling to you, since settings like `httpx.Timeout(120)` and `timeout=(5, 60)` are per-chunk read timeouts that let a trickling response block forever. The recommended route in Python is the Anthropic SDK, specifically `client.beta.sessions.events`. If a hand-written poll loop is unavoidable, enforce a wall-clock limit with an explicit `time.monotonic()` check or `asyncio.wait_for()`.